"So do we need to buy hardware to run the model as well?" a developer at an architecture-software vendor asks when the team plans to bring its drawing-review agents in-house.

The answer depends on separating what is stored from where model requests go. With self-hosted Claude Managed Agents, launched on November 12, 2026, the customer ran the whole Managed Agents service on its own infrastructure, and three things were kept there: agents, sessions, and session history. The server still sent its model requests to a provider. Anthropic was that provider unless the customer picked a different one.

The vendor therefore plans storage for the agents, their sessions, and their history, and decides whether to keep Anthropic as the provider. Its Anthropic account team handles the request for access.